**`CLAUDE_CODE_MODEL_CAPABILITIES=-effort`**

`CLAUDE_CODE_MODEL_CAPABILITIES=-effort` is the fix that Claude Code 2.1.359 (January 5, 2027) gave for requests failing behind a proxy after effort was switched on. That version made effort on by default on Bedrock, Vertex AI and the Claude apps gateway. The default also covered model names Claude Code doesn't recognize, such as newer models and inference profile ARNs. If requests fail behind a proxy after the change, set:

```
CLAUDE_CODE_MODEL_CAPABILITIES=-effort
```